**Q: Wouldn't a field that the Claude API omitted just raise an error when I access it? I planned to catch that to detect missing values.**

For documented response fields in the Anthropic Python SDK, you get `None` instead. A field is `None` when the API sent `null` and also when the API left it out, so the value alone can't separate the cases. What does is `model_fields_set` on the response: test whether the field's name is in it.

```python
response = client.messages.create(
    model="claude-opus-5-6",
    max_tokens=1024,
    messages=[{"role": "user", "content": "Hello"}],
)
if response.stop_sequence is None:
    if "stop_sequence" not in response.model_fields_set:
        print("field was not in the response")
    else:
        print("field was null")
```

An absent name means omitted. A present name with a `None` value means `null`.